Catching every event that follows a user message in a Claude Managed Agents (beta) session requires listening before speaking. Between the send and a later connection there is a gap, and whatever the session emits during that gap is absent from the server-sent events stream. Opening the stream ahead of the send removes the gap. With the Go SDK, this means `client.Beta.Sessions.Events.StreamEvents` is called earlier in the program than `client.Beta.Sessions.Events.Send`. This ordering goes by the name stream-first.